"Things Claude gets wrong" is the last section of the example CLAUDE.md in Claude Academy's AI-native SDLC playbook, written for an insurer's customer portal whose backend is claims-api. CLAUDE.md is the file Claude Code reads at the start of every session. The section holds explicit prohibitions, each followed by its reason:

```markdown
## Things Claude gets wrong
- Do not log request or response bodies in claims-api; they can hold PII.
- Do not bump dependency versions; the platform team owns them.
```